**Finding out how much Claude Code usage costs**

Where an administrator looks up Claude Code spend depends on who bills for it. If the organization deploys through a cloud provider, the figures appear in AWS Cost Explorer, GCP Billing, or Azure Cost Management. An administrator on a Teams or Enterprise plan who wants usage and spend broken down by user opens the organization's analytics settings and reads the spend report.